Starting versions of a migration's rulebook, inventory and Claude Code settings come as three files: RULEBOOK.md, inventory.tsv and settings.json. An account of why each rule exists accompanies them, so a team sees the reasons along with the rules. These materials are found in the `templates/` directory of the Claude Code Migration Kit, in the GitHub repository anthropics/code-migration-kit-with-claude-code.